**Review my Update Bundle Repositories body before I run it?**

```json
{
  "repositories": ["acme/*", "acme/api", "tools/cli"],
  "read_only_repositories": ["tools/cli"]
}
```

*I expect Claude Tag to sort out the overlaps.*

It will refuse them, and since one refused entry makes the Claude Tag API (beta, Claude Enterprise organizations only) store nothing, neither list would change.

Your body has two overlaps. The write access list can't hold both `acme/*` and `acme/api`, a repository of the same owner. The read-only list can't name `tools/cli`, because the write access list covers it in the same request.

A third rule applies when you send only one list: an added entry can't cover a repository that the Bundle holds in the other list. Moving a repository between lists therefore requires sending both.